The developer of an internal reporting tool copied the names of Claude's file-making abilities from a colleague's chat message, and now doubts the spelling. Before writing any requests, she wants to ask the platform itself what Anthropic offers.

The Skills API answers that question. It lists Agent Skills, which add specialized expertise such as document creation to Claude. Passing `source="anthropic"` returns the ones that Anthropic manages. In the Python SDK, with `client` already set up earlier in the script, the call looks like this:

```python
skills = client.skills.list(source="anthropic")

for skill in skills.data:
    print(f"{skill.id}: {skill.display_name}")
```

The Skills are found in `skills.data`, and the loop prints each one's `id` and `display_name`. The output shows four Skills: `pptx` for PowerPoint, `xlsx` for Excel, `docx` for Word, and `pdf` for PDF.